**`x-claude-code-agent-type`**

`x-claude-code-agent-type` is a Claude Code gateway hint header (v2.1.273 or later; needs `CLAUDE_CODE_GATEWAY_HINT_HEADERS=1` except on a direct Anthropic API connection) that reports the kind of subagent behind a request. The value is a built-in type name such as `Explore`, `Plan`, or `general-purpose`, or else `custom` for a user-defined agent, `teammate` for an agent team member running in the lead's process, or `fork` for a fork. Only a subagent's own turns include it. Its compaction and side requests keep the agent ID without a type, and a user-chosen agent name is never sent.